Before installing an agent server for a marina's berth-scheduling tool, a developer opens a password generator. He plans to invent a long random string for the booking site to send, plus another for his terminal tools.

He can skip that step. Setup of a self-hosted Claude Managed Agents server generates the server API key, the credential that authenticates requests to your server. It does the job that a Claude API key does with the service that Anthropic hosts.

Three kinds of caller hold it:

- your applications, such as the booking site;
- the `ant` CLI;
- the admin CLI, `cma-server-admin`, which creates environments and their environment keys.

So the site and both terminal tools use the generated key. Workers, which poll the server and run the agent's shell and file tools, hold an environment key, and the credential for model calls stays with the server.